A backend developer has Claude Code set up his M5Stack handheld and worries about minutes of silence that look like a freeze. The m5-onboard skill (cwc-makers plugin) addresses this by telling Claude not to run `onboard.py` as a foreground command in the Bash tool. That tool doesn't stream output back until the command exits, and this command runs 2–3 minutes. The silence looks identical to a hang, and the skill warns that the assistant will usually give up before the button prompt reaches the user.

The skill says to run with `run_in_background: true` and `tee` the output to a log file:

```
python3 scripts/onboard.py --apps buddy 2>&1 | tee /tmp/m5-onboard.log
```

Claude then watches the log with the Monitor tool or periodic `tail` via Read. Adding `2>&1` alone is not the fix, because the problem is streaming rather than redirection. People running the script in their own terminal see all output live.